# Peer sign-off form for clearing an attestation

A team may want a second reader before a clear, because on the Security posture page in claude.ai every member who can attest is also able to clear. An attestation is a value saved on a control, and clearing removes it. This sample form is a team's own practice and is not part of the product.

**Part A: costs acknowledged**
- [ ] The comment will be deleted, even if we cannot see it, and it cannot be restored.
- [ ] If the attestation is still in effect, it will end.
- [ ] The page may not let us attest on this control again afterward.

**Part B: command located**
- [ ] In the control's details, we found **Clear attestation** in the actions menu at the end of the attestation's line, or
- [ ] we found a button with a trash icon, as on an ended attestation for an automatic or information-only control.

**Part C: confirmation read**

The page asks for confirmation, and the text usually depends on which comment-related refusal message appeared. Tick this box if the exception applies:
- [ ] The value is Accepted risk or Failed, the control is automatic, and a note says the attestation is not in effect because the control's check passes.

In that case the earlier message is irrelevant. Expect a warning that any saved comment ("reason" for an accepted risk) will be deleted and that clearing cannot be undone, without the sentence about a comment that could not be loaded.

**Part D: record**

The Activity Feed logs the clear but does not indicate that a comment was deleted. It holds no entry for an earlier comment-related refused save.